**Claude Artifacts: Definition and Tools**

In Anthropic's Claude product, an artifact is anything Claude makes for a user. The term covers a design, an animation, a deck, a document, a dashboard, or a small interactive tool. An artifact opens beside the conversation, and the user can edit it, return to it later, and share it with a link.

Anthropic presents Claude Artifacts as a way to make polished content through a conversation with Claude. The user can steer and edit the result at any time, share it, or export it. Five named tools belong to Artifacts: Claude Design, Claude Slides, Claude Docs, Claude Dashboards, and Claude Motion.

There are two starting points. A user can ask for an artifact in any conversation with Claude, or begin from the Artifacts tab. That tab also serves as the place where everything the user has made is saved.

Anthropic's Artifacts page sorts the five tools under three uses, and most tools appear more than once. "Show your numbers" lists Claude Slides, Claude Dashboards, and Claude Motion. "Pitch and launch an idea" lists Claude Design, Claude Docs, Claude Slides, and Claude Motion. "Keep the team aligned" lists Claude Docs, Claude Dashboards, and Claude Slides. Claude Slides is the only tool named under all three headings, and Claude Design is the only one named under a single heading. Claude Docs, Claude Dashboards, and Claude Motion each appear twice.